An admin of a Console organization can turn off API key authentication. Once that happens, a key that Claude Code sends for the organization is refused by the API. The cause is the admin's setting in the Console. Claude Code reports the refusal with the message "Your organization has disabled API key authentication", which needs version v2.1.169 or a later release to appear.